Yuki in IT operations wants to email each employee a summary of their Claude allowance. She has been matching IDs to addresses by hand in a separate spreadsheet, and some of the people on it have since left.

For her Claude Enterprise organization, List Effective Spend Limits (`GET /v1/organizations/spend_limits/effective`), a beta Claude API endpoint unavailable to Claude Console organizations, identifies the person in each row's `actor`. A user actor looks like this:

```json
{
  "deleted": true,
  "email_address": "email_address",
  "name": "name",
  "type": "user_actor",
  "user_id": "user_01WxYzAbCdEfGhJkMnPqRsTu"
}
```

`user_id` is a tagged ID, and `deleted` is a boolean that is true only for deleted accounts. `name` and `email_address` are null when the account is unavailable or has been deleted, so Yuki skips rows with no address. She checks for `"type": "user_actor"` first, because an actor can also be a `scoped_api_key_actor`.